**When a cloud session in Claude Code on the web restarts, I assume its subagents are gone and I have to launch them again by hand. Still true?**

No. The Claude Code 2.1.341 release, dated December 9, 2026, added automatic resuming of subagents to Claude Code on the web. After a cloud session restarts, its subagents resume without you relaunching them. Their permission prompts also remain answerable, so if a subagent asks for approval you can still respond to it. This addition was listed for cloud sessions in Claude Code on the web.